**TypeScript, Claude Agent SDK. Minimal example of getting schema-validated JSON from an agent?**

Import `query` from `@anthropic-ai/claude-agent-sdk`, put your JSON Schema under `options.outputFormat` with `type: "json_schema"`, and iterate the messages with `for await`. This feature is called structured outputs, and the validated data arrives in the result message's `structured_output` field.

```typescript
import { query } from "@anthropic-ai/claude-agent-sdk";

const schema = {
  type: "object",
  properties: { company_name: { type: "string" } },
  required: ["company_name"]
};

try {
  for await (const message of query({
    prompt: "Research Anthropic and provide key company information",
    options: { outputFormat: { type: "json_schema", schema: schema } }
  })) {
    if (message.type === "result" && message.subtype === "success" && !message.is_error && message.structured_output) {
      console.log(message.structured_output);
    }
  }
} catch (error) {
  console.error(`Session ended with an error: ${error}`);
}
```

Install the SDK first. Keep the `try`/`catch`, since a single-shot `query()` throws after yielding an error result such as `error_max_structured_output_retries`.